**Q: My app already knows what each conversation should be called. Can I name the session myself in the TypeScript Agent SDK instead of getting a generated name?**

Yes, pass `title`. Version 0.2.113 of the Claude Agent SDK for TypeScript added a `title` option to `query()`. It sets the session title and skips auto-generation, so no title is generated for that session:

```ts
title: "Weekly dependency review"
```

There is also an environment route. Version 0.2.110 had already made automatic session-title generation respect two variables, `CLAUDE_CODE_DISABLE_NONESSENTIAL_TRAFFIC` and `CLAUDE_CODE_DISABLE_TERMINAL_TITLE`. Those variables govern the automatic generation, whereas the `title` option is the one that supplies a name of your choosing.